Gareth finished animating a custom robot for his Claude desk pet and checked the folder size: 2.5MB. That is too large to load, and he doesn't want to redraw anything.

A character pack for Anthropic's claude-desktop-buddy device is a folder with `manifest.json` and 96px-wide GIFs, and the whole folder must fit under 1.8MB. The repository's README suggests shrinking the GIFs with gifsicle, using these options:

```bash
gifsicle --lossy=80 -O3 --colors 64
```

According to the README, this typically cuts 40–60%. For Gareth's 2.5MB of GIFs, a typical result would land between about 1.0MB and 1.5MB, inside the limit. The range is typical and not guaranteed, so he checks the total folder size afterward, before dragging the pack onto the drop target in the Claude desktop app's Hardware Buddy window.